The quote-build skill in the Claude for Manufacturing plugin has a CAM path, which uses Autodesk Fusion for CAM-derived hours, and a feature path. When Fusion or its Manufacturing workspace is unavailable, it uses the feature path only, says so on the internal sheet and claims no toolpath check. When plant cutting data is missing, the CAM path runs on library feeds labelled `fusion_default` at rung 4, the first-principles rung of the hours ladder. The feature path cannot time a cut in that case, so the operation is rung 4.